**Beyond picking a database, what data-handling work comes with giving a commerce agent long-term memory?**

Anthropic's commerce agents guide (September 2, 2026) points out that this memory holds personal data, that the facts worth remembering are often the most regulated, and that rules differ between jurisdictions. It treats memory as a data-handling design problem and lists four practices:

- Decide which types of memories you will hold, and enforce that with a validator at the write path rather than in the prompt alone.
- Let users see, correct and delete what is stored, with deletion wired into account-deletion and data-request flows.
- Set a retention period, which also helps keep facts fresh.
- Make memory a per-deployment switch, so regions that can't take on these obligations can run without it.